An hour spent hunting for a "scale factor" setting turned up nothing for a dairy co-op's developer. Claude schedules milk pickups in a desktop program, the screen captures are shrunk before sending, and the developer assumed the library would translate positions back.

With the computer toolset, in beta in the Python and TypeScript SDKs, that translation belongs to the driver, the developer's subclass of `BetaAbstractComputerToolset20260801`. Each `coordinate`, each `start_coordinate` and both corners of a `zoom` `region` are pixel positions in the screenshots the driver returned, and the SDK hands them over unchanged.

Because the co-op's screenshots differ in size from the display, the driver converts in two directions. Points from Claude become display pixels before any action, and the position reported by `cursor_position` becomes screenshot pixels before it is returned. A click or scroll without a `coordinate` acts at the cursor and has nothing to convert.